**Slow follow-up questions in a warehouse inventory assistant**

A developer builds a chat assistant for warehouse managers. A manager asks for stock levels on 40 products, then asks follow-up questions about the same numbers. Every follow-up starts from an empty environment, and the lookups are spread over many small scripts.

The assistant uses programmatic tool calling on the Claude API, where Claude writes Python that calls the developer's tools inside a code execution container (tool version `code_execution_20260120` or later). Two performance practices address this symptom. First, reuse the same container across related requests, which maintains state between them. Second, batch similar operations into a single code execution when possible, so that the 40 stock lookups run in one script. Batching helps because the model is not re-sampled between tool calls made within one code execution.